**A shared config file that injects sampling settings**

Many integrations merge a block of default settings into each outgoing request. If that block holds sampling values, every Messages call and Message Batch request made with Claude API version `2026-10-21` returns a 400 error, including when the values merely restate the defaults. The fix is deletion, not adjustment: take `temperature`, `top_p` and `top_k` out of the request entirely. In the newest major SDK and CLI releases these parameters no longer exist.